**Comparing two migration skills in the Descope plugin for Claude**

Migration from other identity providers is one of the areas covered by Descope, a plugin in the Claude marketplace listed under Engineering, APIs and Code. Two of its skills are each dedicated to a single provider, and their descriptions follow the same pattern.

| | `auth0-to-descope` | `azure-ad-b2c-to-descope` |
|---|---|---|
| Moving from | Auth0 | Azure AD B2C (Azure Active Directory B2C) |
| Moving to | Descope | Descope |
| When it applies | Whenever anyone asks about this migration | Whenever anyone asks about this migration |
| Audience | A developer doing the migration, or a technical lead evaluating it | A developer doing the migration, or a technical lead evaluating it |

In this comparison the starting point is what separates the two skills. A question about leaving Auth0 belongs to `auth0-to-descope`, and a question about leaving Azure AD B2C belongs to `azure-ad-b2c-to-descope`. Neither skill is limited to people who have already committed to the move, since both name the technical lead who is still weighing it alongside the developer who is carrying it out.

The plugin's summary description names seven providers for migration: Auth0, Okta, WorkOS, Stytch, PingOne, Frontegg and FusionAuth. Azure AD B2C is absent from that summary line, but it has its own skill in the list of what the plugin includes.

Beyond migration, the same summary covers integration, Terraform, FGA (fine-grained authorization) schemas, security review, BYOS ("Bring Your Own Screen") custom UI and Descope flows.